**Getting token totals when my listener wasn't connected**

*My worker restarted and missed part of a Claude Managed Agents session stream. Were the usage numbers only on the live stream, or can I still get them from events?*

They are still available. The `session.usage` event appears both on the session stream and in the session's event history, and it carries the same cumulative snapshot in each place. That snapshot contains the session's `usage` object (`Usage` in C# and Go), with token counts, server tool use, active time and list cost. If the session has a budget, meaning a spend cap, the snapshot also includes `budget` (`Budget` in C# and Go). Once your worker is reading the stream again, these events let it observe totals with no need to poll the session. Managed Agents is a beta feature.